**Q: I pressed ctrl+enter in Claude Code while a tool was still running. That kills the whole turn, right?**

It used to, but Claude Code 2.1.281 changed that. The shortcut is called "send now", and it is bound to ctrl+enter or to the sequence ctrl+x ctrl+s. Before that release, using it cancelled the turn in progress. Version 2.1.281 changed send now so that it moves any running tools to the background instead of cancelling the turn. The change covers both key bindings, so ctrl+x ctrl+s treats running tools the same way that ctrl+enter does.